Postman's plugin for Claude Code advertises seven kinds of API work on its Claude marketplace listing. According to that listing, users can sync collections, generate client code, discover APIs, run tests, create mocks, publish docs, and audit security. The listing groups these tasks under full API lifecycle management and says the plugin is powered by the Postman MCP Server.